**Q: I changed Tool access in one Claude chat and assumed it was a one-off. Now my Connectors in new chats setting is different. Is that a bug?**

No, that is how it works. **Tool access**, reached from **+** in the message box, controls when Claude loads connector tools. The option you select there applies to the current chat, and outside a project it also becomes your **Connectors in new chats** setting. Making the change inside a project isn't a sure way around this, because it can change that setting as well. To set the option for new chats again, go to **Settings > Capabilities** on claude.ai or in the Claude desktop app and select it from the **Connectors in new chats** menu.